**Checking that a Claude Tag token is meant for your gateway**

To confirm that a federated agent access token from Claude Tag is addressed to your gateway, hand your verification library's audience option the address exactly as the console saved it: `https://` plus the host in lowercase, leaving off any path or trailing slash. Avoid matching the raw value against a string yourself, because the token carries a one-element JSON array. The claim being checked is `aud`, and a wrong audience value makes the gateway reject every token.